**Q: Bug reports on Claude Cookbooks are only for code that crashes, right? A dead link in a notebook seems too minor to count.**

A dead link counts. The issue guidelines for Claude Cookbooks (the anthropics/claude-cookbooks repository on GitHub, file `.github/ISSUE_GUIDELINES.md`) name four kinds of problem that belong in a bug report:

- broken links or missing files
- code that doesn't execute properly
- incorrect or outdated information
- missing dependencies or setup issues

Code that fails to run is only one of the four. A link that goes nowhere, an explanation that has become outdated, or a dependency missing from a notebook's setup is also a valid reason to file a bug report.